The email-sequence skill of Anthropic's Marketing plugin lists expected benchmarks for onboarding and lead nurture email sequences. For onboarding it gives an open rate of 50-70%, a click-through rate of 10-20%, a conversion rate of 15-30% and an unsubscribe rate under 0.5%. For lead nurture it gives a 20-30% open rate, a 3-7% click-through rate, a 2-5% conversion rate and an unsubscribe rate under 0.5%. Claude is told to adjust these for industry and audience when the user has provided that context.